Processing a batch of Claude requests can take up to 24 hours, although most batches finish in less than 1 hour, and results are collected only when processing has ended for all requests. During that gap the prompts and the finished responses need somewhere to live. The server stores both inputs and outputs until batch completion and result retrieval. This storage is inherent to batch processing as implemented by the Message Batches API, and it follows from the asynchronous design.